**Choosing plain JSON over a language type**

Where did the schema come from? That question decides how to supply it for structured outputs on Claude Platform, the feature that holds Claude's response to a JSON schema. If your program reads it from disk, lifts it out of an OpenAPI spec, or constructs it while running, then no type in your language is its origin. In each of those cases, send it as plain JSON, the approach known as using a raw JSON schema.